**I work on access-to-justice projects, and a colleague told me Adalat AI's CEO sees their WhatsApp chatbot as something other countries could copy, provided it works in India first. Did he really frame it that way?**

Yes, your colleague has it right, including the condition. Utkarsh Saxena, co-founder and CEO of the legal-tech nonprofit Adalat AI, spoke about the Claude-powered chatbot that gives Indian litigants court case information on WhatsApp. In Anthropic's case study he said, "If the chatbot proves itself in India, the model is replicable across the Global South." He also put a scale on it: "The Anthropic partnership could scale with us into common-law jurisdictions serving over two billion people." Both statements are Saxena's view of what could happen.